Reasoning over tool calls is a default tendency of Claude Opus 4.8: given the option, the model leans toward working a problem out itself instead of invoking a tool. In most cases this produces better results. The tendency can be shifted with the effort parameter, the Claude API setting that tunes intelligence against token spend. Increasing effort raises the level of tool usage, and this lever is especially useful in knowledge work.